Two versions of the same grouping rule, one daily and one monthly, gave a bookkeeper different counts over identical data, and she suspects an error.

In TRES Finance that difference is expected. The tres-rollup-review skill in the TRES Finance plugin for Claude Code measures a rollup rule with the `subTransactionRollupRulePreview` query, and it tells Claude always to pass `$interval` set to the candidate's interval, `DAY` or `MONTH`. The interval governs how the eligibility-window boundary is normalized, so a MONTH rule and a DAY rule over the same data can return different counts of sub-transactions. The date arguments work differently: `startDate` and `endDate` are optional `YYYY-MM-DD` values, and they are omitted when the preview should cover the rule's full unbounded range.